A QA engineer is asked to prove that letting an agent keep notes between sessions helps. Her first attempt compared two different tasks on two different days, so the results told her little.

For the Claude API's client-side memory tool (`memory_20250818`), the Claude Cookbook context engineering notebook (March 20, 2026) uses a controlled comparison. A first session saves findings to `/memories`. The same follow-up task then runs twice with `max_turns=12`, and only the storage backend and label change:

```python
empty_memory = MemoryToolHandler()
memory_s2_without = run_research_session(
    S2_TASK, memory_handler=empty_memory, max_turns=12, label="memory/s2-without"
)
memory_s2 = run_research_session(
    S2_TASK, memory_handler=memory, max_turns=12, label="memory/s2-with"
)
```

In this Python code, `MemoryToolHandler` and `run_research_session` belong to the notebook, `S2_TASK` is the follow-up prompt, and `memory` is the first session's handler. She then compares file reads and context size. The notebook recorded eight document reads against four, and about 333,000 tokens against about 170,000.